**Quiet failures of automatic prompt caching on the Claude API**

Some caching mistakes on the Claude API produce a 400 and get fixed immediately. Others let every request succeed. Automatic caching, enabled by a top-level `cache_control` field, chooses its own breakpoint (the end of the cached prefix), and three of its outcomes arrive without an error.

*The breakpoint lands earlier than expected, or nowhere.* Automatic caching aims for the last block. When that block is not an eligible target, the system silently retreats to the nearest eligible one, and when there is none it does not cache at all.

*The breakpoint lands too late.* Take a translation service that sends a long shared style guide followed by a different passage each time. The automatic breakpoint falls after the passage, so each request pays the write premium on text that will never be read from cache. The same holds for any prompt ending in retrieved rows, per-request context or a one-off question. In `usage`, `cache_creation_input_tokens` shows up on every request while `cache_read_input_tokens` never covers the full shared prefix. The remedy is an explicit marker where the shared part ends, with the passage following unmarked in `messages`:

```json
"system": [
  {"type": "text", "text": "<shared style guide>", "cache_control": {"type": "ephemeral"}}
]
```

*The earlier entry falls out of reach.* The lookback window spans 20 blocks. One turn that appends more than 20 positions can miss the previous entry, and explicit breakpoints are the tool for such turns. Consecutive `tool_use` blocks count as a single position, as do runs of `tool_result` blocks.

Since none of these raises an error, a standing check helps: assert that a second identical request reports `cache_read_input_tokens > 0`, or monitor the `usage` fields.